# A note to a new teammate about workflow settings that don't exist

Welcome aboard. You asked where we configure the limits for dynamic workflows in Claude Managed Agents (the beta behind the `managed-agents-2026-04-01` header). We don't: every one of those limits is set by the server and none is configurable. A dynamic workflow run is something the agent starts for work with many pieces, and three of its limits shape our daily work.

The first is lifetime. By default a run gets 24 hours, and one that outlives its lifetime finishes with `result.error.type: "timeout_error"`. Our code has no way to set this. The agent is able to give a run a shorter lifetime, and that is the only adjustment. Please don't leave runs paused overnight on the assumption that the clock stops, since a pause might not hold it back.

The second is the number of open runs. A session allows 10 at once by default, and idle runs occupy a place just as active ones do. If the agent tries an eleventh, its tool call errors, no run comes into being, and our stream handler sees a `workflow_run.error` carrying `workflow_run_id: null` and `error.type: "max_workflow_runs_error"`. There is no cap on how many runs a session goes through in total, so a long session can keep starting new ones as earlier ones end.

The third is label length. Names of runs and phases are cut to 64 characters, descriptions to 256. If our dashboard shows a clipped name, the server did the clipping; put the distinguishing words early.

Those numbers aren't the full list, either. The server limits workflows in further ways, so write handlers that tolerate an error you haven't seen before.